**I'm new to Anthropic's theme-factory skill and picked Ocean Depths for a report. Which fonts should my titles and paragraphs be in?**

Set your titles in DejaVu Sans Bold and your paragraphs in DejaVu Sans. The Ocean Depths theme file, `skills/theme-factory/themes/ocean-depths.md` in the `anthropics/skills` GitHub repository, names only these two fonts under its Typography heading:

```markdown
- **Headers**: DejaVu Sans Bold
- **Body Text**: DejaVu Sans
```

Both belong to the DejaVu Sans family, so Ocean Depths separates headers from body text by using the bold face for headers instead of bringing in a second typeface.